**Tag key on chats and sessions: allowed vs. required. One field in the compliance feed or two?**

Two fields, each tied to its own action. In the Compliance API feed (`GET /v1/compliance/activities`), a `claude_project_tag_key_updated` activity records a change to a tag key, which is a label for Claude projects such as a cost code.

`allow_on_chats_and_sessions` is true when people can now put the key on chats and sessions. It is null unless `action` is `"allow_on_chats_and_sessions_updated"`.

`require_on_chats_and_sessions` is true when an admin now requires the key on chats and sessions. It is null unless `action` is `"require_on_chats_and_sessions_updated"`.

Read `action` first. A null under any other action only means that the activity is about a different change, and it tells you nothing about whether the key is allowed or required.